**Q: We haven't settled on federated or manual credentials for our MCP tunnel. How does the list of deploy inputs differ between them?**

Two inputs are common to both modes of an MCP tunnel on Claude Platform (research preview): the tunnel ID (`tnl_...`) and the tunnel domain (like `abcd1234.tunnel.anthropic.com`). Both are on the tunnel's detail page in the Claude Console.

With programmatic access (Workload Identity Federation), you add:
- The federation rule ID (`fdrl_...`), from the **Rules** tab of the Workload identity page.
- The organization ID, a UUID shown at `platform.claude.com/settings/organization`.

Without programmatic access, you add:
- The tunnel token, revealed with the eye icon next to **Token** and treated as a secret.
- A CA certificate that you generate and register on the tunnel.